**A hanging hook command stops a model switch in Claude Code**

If the command behind a model-switch hook hangs or runs too long, Claude Code doesn't let the switch through. Silence past the time limit counts as a block, so the session stays on the model it was using. There are two remedies: repair the hanging command, or give that particular hook a larger `timeout` value. Afterward, request the switch once more. Claude Code identifies the slow hook by name in the reason it reports, `PreModelSwitch hook <name> did not respond before its timeout`.